A long conversation or document can work fine with an AI model right up to the point where it stops working, and a warning does not always appear. Content gets cut off quietly because the context window, which holds all the model can attend to, has a fixed size. Claude Academy's AI Capabilities and Limitations course names this failure mode silent truncation. It describes the Working Memory property as having a cliff, in contrast to the gradient seen in other model properties.